Three machines share one project at a community radio station: a Mac in the studio, a Linux box in the closet and the producer's Windows desktop. The volunteer automating playlist reports with Claude Managed Agents (beta) hopes for a single install instruction for all of them. One script installs the `ant` CLI on macOS, Linux and Windows Subsystem for Linux (WSL):

```bash
curl -fsSL https://platform.claude.com/install/ant.sh | sh
```

On the Mac and the Linux box it runs in an ordinary terminal. On the Windows desktop, the producer can run it inside WSL. That machine carries one more rule: if he signs in with `ant auth login` inside WSL, he should run his code inside WSL as well, so that the code finds the sign-in.